Wanting a particular invitee placed on a higher seat tier is understandable, but the invite request cannot express it. For Claude Enterprise plans with a finite pool of purchased seats, each invitation receives a seat from the lowest tier with availability, chosen without input from the caller. The Admin API endpoint involved, `POST /v1/organizations/invites`, offers no parameter for seat or tier.